**Runbook: a vendor changed its MCP URL, or a tool expects a new variable name**

*Applies to:* vault credentials in Claude Managed Agents (beta, header `managed-agents-2026-04-01`). A vault is the collection of credentials associated with one end user, and sessions reference it by ID.

**Background.** Every credential is identified by a key. MCP credentials use `mcp_server_url`, the address of the server they authenticate to. Environment variable credentials use `secret_name`, the name of the variable. Neither key can be edited after creation.

**Steps**

1. Find the credential that holds the outdated key. In SDK code, search for the local spelling: `mcpServerUrl` in Java, `mcpServerURL` in PHP, `McpServerUrl` in C#, `MCPServerURL` in Go, and `secretName` (Java, PHP) or `SecretName` (C#, Go).
2. Fetch the secret from its origin. Values such as `token` and `secret_value` are write-only and never come back in API responses.
3. Archive the outdated credential.
4. Create a replacement under the new key. A vault holds a maximum of 20 credentials, so check the count for users with many integrations.
5. Start a session that uses the vault and exercise the integration.

**If step 4 returns a 409.** An active credential in that vault already has the same `mcp_server_url` or `secret_name`. Check whether a colleague or an earlier run has created the replacement.

**Why step 5 matters.** A successful create says nothing about whether the secret works. The platform stores credentials as provided and first validates them at session runtime. A mistyped token shows up as an authentication or downstream error that is emitted during the session, and the session keeps going. Look for that error directly, because a session that runs to the end may still have used a bad credential.